An architecture firm's tooling group keeps a sticky note on the monitor: "signed out again? redo the browser step." The group builds floor-plan review agents on a self-hosted Claude Managed Agents server and signs in from the terminal through the firm's identity provider.

The note describes the standard behavior. The token from terminal login expires, and the developer then repeats the command:

```bash
./cma-server-admin login https://cma.example.com
```

An administrator can have the `ant` CLI renew the token instead. The change is one more scope, `offline_access`, in `login_scopes`, a field of the provider's issuer entry under `auth.issuers` in the settings file:

```yaml
login_scopes: [openid, cma-server.access, offline_access]
```

The existing scopes remain in the list, because they are what the provider needs to issue a token for one of the entry's `audiences`.